**My prompt is two sentences long, yet a request with the computer toolset on Claude Sonnet 5 shows thousands of input tokens. Where are they coming from?**

Mostly from the declaration itself. Listing `computer_toolset_20260801` in `tools` with its default members adds about 4,500 input tokens: about 4,590 on Claude Sonnet 5 and about 4,520 on the other supported models. That amount covers the definitions of the member tools (such as `screenshot`, `left_click` and `zoom`) and the tool use system prompt.

Turning off `zoom` through `configs` removes about 410 of those tokens:

```json
{
  "type": "computer_toolset_20260801",
  "configs": {
    "zoom": { "enabled": false }
  }
}
```

The trade-off is that `zoom` lets Claude inspect a region at full resolution, which helps with very small click targets.